A seed catalog prompted market gardener Bea to pick a new password, and she changed it on the catalog's website. Claude, which places her orders there, still holds the old one.

The fix is in saved logins, the beta feature that lets Claude sign in to websites in its browser, rolling out gradually on Pro, Max, and Ultra plans in the US. Bea goes to Settings > Capabilities > Saved logins, selects the catalog's login, chooses "Update password," and enters the new one.

"Update password" changes only the copy that Claude keeps. It doesn't alter the password on the site, so it can't be used to set a new password for the catalog account; that change happens on the website. The update also restarts the expiry clock: saved passwords expire 90 days after they were last saved, and Bea's 90 days begin again.